**Which events does one advisor consultation produce in Managed Agents, and is the order fixed?**

When an agent in Claude Managed Agents (beta) consults its advisor model, the platform runs a thread named `anthropic.advisor`, and you typically see:

1. `session.thread_created`
2. `session.thread_status_running`
3. `agent.thread_message_received`, which holds the advice
4. `session.thread_status_idle` with `stop_reason: end_turn`
5. `session.thread_status_terminated`

That order is typical rather than guaranteed. The advice event may arrive after the advisor thread's idle and terminated events, so neither one signals that the advice has been delivered. Code that needs the advice should key on the `agent.thread_message_received` event itself. Advisor models are unavailable on Amazon Bedrock.